**The `"project"`, `"local"` and `"user"` setting sources**

`"project"`, `"local"` and `"user"` are the three setting sources that the Claude Agent SDK distinguishes in the `setting_sources` option of `ClaudeAgentOptions` (Python).

- `"project"` maps to `.claude/settings.json`, which is version-controlled and shared with the team.
- `"local"` maps to `.claude/settings.local.json`, which is gitignored and holds local settings such as hooks.
- `"user"` maps to `~/.claude/settings.json`, the global user settings.

A list can combine several sources:

```python
ClaudeAgentOptions(setting_sources=["project", "local"])
```